To show all component types in one plugin, the create-cowork-plugin skill in Anthropic's knowledge-work-plugins GitHub repository offers a full-featured template with skills, agents, hooks, MCP integration and tool-agnostic connectors. The agent is defined in `agents/ticket-analyzer.md` and the hooks in `hooks/hooks.json`, with `.mcp.json` and `CONNECTORS.md` at the plugin root. There are three skills: `standup-prep`, `create-ticket` and `team-processes`, the last of which has a `references/workflow-guide.md` file. `example-plugins.md` calls this sample `engineering-workflow`.